Metrics from the Claude Code Analytics API are daily and broken out by user. Six measures are covered for organizations on the Claude Platform:

- sessions
- lines of code
- commits
- pull requests
- tool acceptance
- estimated cost by model

The cost figure is an estimate and is split by model. A Console Admin API key is the credential used to retrieve all of these.